A game studio has reorganized its teams, and the label on a bucket it registered with the Claude API still carries the old team's name. The operations lead wonders whether she can change it while the bucket is active, or whether she has to wait.

She does not have to wait. In the Claude API's External Storage beta, where External Storage means a registered bucket in the organization's own cloud account, the Update External Storage endpoint works in any status:

```
POST /v1/organizations/external_storage/{external_storage_id}
```

Update External Storage renames the storage or clears its name. Whether the storage is pending configuration, available, active or draining, she can give it the new team's name or remove the name altogether. The method is `POST`, with the storage's ID in the path.